# Code Review: `ant apply` Files for a Nightly Managed Agents Deployment

This pull request adds Claude Managed Agents resources to be synced with `ant apply`, the Anthropic `ant` CLI command that reconciles repository files with the API. The proposed tree:

```
skills/pr-summary.md
memory_stores/notes.yaml
vaults/team.yaml
deployments/nightly.md
```

**`skills/pr-summary.md`: change requested.** A skill is a directory whose root contains `SKILL.md`. Please move this to `skills/pr-summary/SKILL.md`.

**`memory_stores/notes.yaml`: approved.** A YAML file is the right form for a memory store.

**`vaults/team.yaml`: change requested.** The draft includes a token. A vault file defines only the container, meaning `display_name` and metadata, and a credential never belongs in it. Reduce it to:

```yaml
display_name: Team vault
```

**`deployments/nightly.md`: change requested.** The Markdown body is written as though it were a system prompt. That role belongs to the body of an agent file such as `agents/summarizer.md`. In a deployment file, the body is the message that starts each run, and the frontmatter is the deployment create body. Please rewrite the text as the nightly task.

**Tooling.** The pull request description mentions an `ant` release older than 2.18.0. Upgrade first and confirm with `ant --version`, because earlier versions can decline to apply some deployments and agents.

**Before merging.** Paste the output of a dry run, which lists every field in the plan and modifies nothing:

```sh
ant apply --dry-run -v deployments/nightly.md vaults/team.yaml memory_stores/notes.yaml
```

Dropping `--dry-run -v` gives the interactive form, which asks (y)es / (n)o / (d)etails and has to run in a terminal.